# Self-hosted sandbox demos in claude-quickstarts: two families

The anthropics/claude-quickstarts repository keeps its demos for running Managed Agents sessions on your own infrastructure under `managed-agents/self-hosted-sandboxes/`. They fall into two families that differ in how work gets started.

The first family is the four poller demos: `docker/`, `docker-memory/`, `archil/` and `openshell/`. Their runbook is the `CLAUDE.md` file in that directory, while the design is explained in the `README.md` beside it and in each demo's own `README.md`. The Docker demos show the polling pattern most plainly. A self-hosted environment acts as a work queue, and a host process, holding the environment key, claims sessions from it:

```
ant beta:worker poll --on-work on-work.sh
```

For every session claimed, `on-work.sh` launches one short-lived Docker container.

The second family is started by webhooks and has five providers: `cloudflare-containers/`, `cloudflare-worker/`, `daytona/`, `modal/` and `vercel/`. All five use a single agent and a single environment, which are declared in `webhook-demo/` and created by running `ant apply --yes .` inside that directory. `CLAUDE.md` is not their runbook. Each provider's README plays that role, covering setup, deployment, registering the `session.status_run_started` webhook in the Console, and testing. The environment key and the webhook secret belong in the provider's own secret store and never in a file in the repository.

One warning covers both families: never run `ant apply` from `managed-agents/self-hosted-sandboxes/` itself. Started there, the command walks into the poller demos and creates their resources as well. It also leaves behind a `claude-lock.json`, the file of recorded resource IDs, which every directory below then finds first.